**Receiver mode and User OAuth in Zoom Rivet**

The receiver mode of a Zoom Rivet app is one of the things to verify when OAuth install or callback fails. The Rivet troubleshooting guide in the partner-built Zoom plugin, found in Anthropic's knowledge-work-plugins repository, words the check as "Receiver mode supports User OAuth (Lambda receiver caveat)." The mode in use therefore has to be one that supports User OAuth, and the guide singles out the Lambda receiver as the case needing caution.